`data/connect-token`, relative to the deployment directory, holds the connect token for a Claude Enterprise MCP tunnel on Docker Compose. It is written with mode `0400` and with `65532` as both owner and group. To store a replacement after a leak, run this from that directory:

```bash
(
  sudo -v && printf 'Connect token: ' && read -rs TOKEN; echo
  [ -n "$TOKEN" ] && printf %s "$TOKEN" |
    sudo install -m 0400 -o 65532 -g 65532 /dev/stdin data/connect-token &&
    sudo ls -l data/connect-token
)
```

A successful write produces a listing with the current time and a size above zero.